Noor maintains a Python backend for a photo-printing service. To avoid running a second process, she mounted her MCP server's `app` inside the existing web application. Now the server responds with status `500`, and its log says "Task group is not initialized".

For a Python MCP server built to handle Claude file transfers, where a connector's tool receives files from Claude or returns files to it, that status and log message mean that `app` was mounted in another app. The fix is to serve it as its own process.

Once it runs separately, Noor can send the first call of an upload with `curl` to confirm that the server answers, and then test in Claude Code. File transfers are built on an experimental MCP extension, File Uploads and Downloads, so breaking changes are expected.